**How to stop Claude mid-answer, and how to pace a spoken request**

When a spoken reply from Claude heads the wrong way, beginning to talk is enough to make Claude halt and listen. An ordinary speaking style works, with no need for a slower pace or staged gaps between phrases. A complex, multi-part question can go better when it is broken up and each part is asked separately. These three habits apply to Claude voice mode, which is in beta on all plans across Claude Mobile, Claude Desktop, and the web.